A finance director at an exhibition organizer is asked to approve a new tool for the events team. Before agreeing, she wants to know what it claims to do for people who find their event data too tangled to act on.

The tool is ADITUS Evo, an MCP connector in the Claude marketplace that links AI assistants with the ADITUS Evo event platform. Its listing says that it "transforms complex event data into actionable insights" and describes it as "Designed for speed, precision, and scalability". According to the same listing, users can do three things through simple conversational interactions: explore data, automate workflows and make informed decisions. These statements are the listing's own description of the product, so the director can note them in her review as claims made for the connector.